An operations director knows that the shop drawing and the production data do not fully agree: one machine reports numbers but was never drawn, and one drawn machine reports nothing. The worked example in the floor layout contract of Anthropic's claude-for-manufacturing plugin shows how reports from `daily-production-report` handle both cases.

In that example, for the Fairview site, `HAAS-UMC-01` is in the data but on no layout row. Every report lists it under *Not on the floor plan* with its figures. `Bar saw` is the opposite case: it is on the drawing and in no data, so its row is unmapped.

```
| Bar saw | - | - | 0.77,0.64,0.16,0.22 | Cell D | clear | unmapped | - |
```

It is drawn as a neutral outline and listed under *On the plan, not in the data*.